**Structured outputs and `output_config.format`**

Structured outputs is the Claude API feature for getting a response that follows a JSON schema. You send the schema in `output_config.format`, setting `type` to `json_schema` and placing the schema itself under `schema`. The example below asks for an object with one required string property, `city`, and uses `"additionalProperties": false` to allow no other properties.

```json
{
  "output_config": {
    "format": {
      "type": "json_schema",
      "schema": {
        "type": "object",
        "properties": { "city": { "type": "string" } },
        "required": ["city"],
        "additionalProperties": false
      }
    }
  }
}
```